Two people at a publishing firm are looking for training. Nadia, a rights coordinator, just found that she can ask Claude for help in her team's channels and doesn't know what to give it. Bram, in IT, has been told to get the same thing running for other departments.

The product is Claude Tag, and they need different starting points. The Claude Academy course "Introduction to Claude Tag" suits Nadia: it is meant for knowledge workers who have recently gained access to Claude Tag in their channels. It shows how to hand Claude work, check the results, and make it more useful for the team over time. Bram is responsible for setting Claude Tag up for others in his organization, so he should start with the admin setup guide instead.